**Empty `programs.efs`: marking and escalating**

`programs.efs` (`Programs.Efs` in C# and Go) is a customer's Enterprise Frontier Safeguards (EFS) status on their Claude Platform user profile. If it is empty, the customer has no eligibility mark and you found them eligible, create and mark the user profile. Don't mark a user profile that stands for your whole application. If the status is still `null` for a marked customer, ask your Anthropic account team. Customers who apply to Anthropic directly aren't marked.